An operations team has Claude pull figures from a supplier's inventory portal. On plain forms, the agent targets buttons by handles like `ref_3`. On the stock grid, which draws only the rows currently in view and rebuilds them while scrolling, the logs fill with screenshots and clicks at pixel positions.

The switch comes from a known limit of the browser use tool (`browser_toolset_20260801`), which lets Claude act on webpages in a browser the application runs. Element references, the handles that point to items in the page structure, are best-effort. Virtualized lists, canvas-rendered interfaces, and pages that re-render on scroll might not offer stable ones, and the tool's fallback on those pages is screenshots with coordinate clicks. The team's executor should therefore support both routes. When a reference is no longer valid, it can return an error result such as `Error: ref_3 is stale or not found on the current page. Re-read the page to get fresh references.`